Field inspectors for a wind farm file reports from tablets with patchy signal. The app sends notes to the Claude API for tidying, and it needs to save them locally when the request never gets through. The team has a Java client and a C# client.

A network failure happens before any HTTP response arrives, and the Anthropic SDKs raise a separate class for it:

- Python, TypeScript and Ruby: `APIConnectionError`
- PHP: `APIConnectionException`
- Java: `AnthropicIoException`
- C#: `AnthropicIOException`

The Java and C# names differ only in capitalization, "Io" versus "IO", which is easy to miss when copying a handler between the two clients.

```java
try {
    // call the Claude API
} catch (AnthropicIoException e) {   // Java: network failure
    // save the notes and try again later
}
```

Network errors count as retryable, alongside 429 and statuses of 500 or higher.